**In Anthropic's Claude Design campaign example, Claude sends the promo out automatically, right?**

No. In that example on Anthropic's Artifacts page, the send is only staged in HubSpot, and the user decides what goes out and when. The campaign starts from the user's numbers in Intuit QuickBooks. The prompt asks Claude to find last year's weakest revenue month and plan a promo to address it, and it ends with "Show me everything before anything goes out." Three things come back: a promotion plan, branded assets from Canva, and the staged HubSpot send. The example is labeled as made with Claude Design, one of the Claude Artifacts tools.